The `type` field inside `networking` picks the egress policy for a Claude Managed Agents cloud environment, the template from which session containers are built. With `unrestricted`, the container has full egress, apart from a general safety blocklist that still applies. With `limited`, traffic is denied by default, and access opens only through three opt-in fields: `allowed_hosts`, `allow_package_managers` and `allow_mcp_servers`.

```json
{
  "networking": {
    "type": "unrestricted"
  }
}
```

Self-hosted environments ignore this choice, since the `networking` block does not apply to them.